**Q: I'm an admin on Claude Enterprise and need to tell staff that chat and Cowork are merging. Do I have to write all the messaging from scratch?**

No. Claude Academy has a Claude Enterprise end-user rollout kit that gives admins what they need to tell employees about unified Claude, the experience that combines chat and Cowork, and to roll it out in stages. Copy any piece, fill in the bracketed blanks such as [date] and [Your name], and send it under your own name.

Check first that the kit applies to you. Unified Claude isn't yet available for organizations using zero data retention for Claude Code, the HIPAA-ready configuration, or customer-managed encryption keys, so the kit doesn't cover those organizations.